An MCP tool that only wraps an API endpoint falls short of one published standard, which asks for tools that enable complete workflows and carry names matching the natural subdivisions of a task. The same standard wants responses formatted for efficient use of an agent's context, human-readable identifiers where appropriate, and errors that steer an agent toward correct usage. It is the "Strategic Design" part of the quality checklist in the Node/TypeScript guide of Anthropic's mcp-builder skill, which covers existing SDK v1 projects.